A form field asking for an issuer URL has stalled the developer of a concert venue's seating-questions bot. The bot runs on self-managed Kubernetes, and the developer has been searching for a separate identity server that nobody remembers deploying.

With Workload Identity Federation (WIF) for the Claude API, a self-managed cluster's own API server is the OIDC issuer, the party that issues the pods' JSON Web Tokens. The cluster publishes its issuer URL in a discovery document, and one command prints it:

```bash
kubectl get --raw /.well-known/openid-configuration | jq -r .issuer
```

The printed value is the one to register with Anthropic as the federation issuer's `issuer_url`.

One question comes first: does the cluster run SPIRE? If it does, the issuer is the SPIRE OIDC Discovery Provider instead of the cluster API server, and the WIF with SPIFFE setup is the one to follow.